Years of admin consoles taught me that "read-only" means every write gets rejected. So do I need the owner to toggle Claude Tag read-only mode off each time my job updates a channel?

No. Claude Tag read-only mode doesn't block API requests, so calls to the Claude Tag API (beta, Claude Enterprise organizations only) keep working while it is on, and your job can run as usual.

The mode targets manual edits. An organization owner turns it on for two purposes: to stop people from turning Claude on by hand after it has been made off by default in Slack, and to stop most manual changes between runs of a version-control sync. Note the word "most": it doesn't promise to stop every manual change.